**Hi! Our app will use Claude Opus 5.5, Claude Sonnet 5.5 and Claude Haiku 5.5 side by side. What ceilings should I plan around?**

All three have the same standard Claude API numbers, in requests (RPM), input tokens (ITPM) and output tokens (OTPM) per minute:

| Tier | RPM | ITPM | OTPM |
| --- | --- | --- | --- |
| Start | 4,000 | 2,000,000 | 400,000 |
| Build | 10,000 | 5,000,000 | 1,000,000 |
| Scale | 13,000 | 10,000,000 | 2,000,000 |

These are three separate allowances, so Haiku 5.5 traffic doesn't reduce what Opus 5.5 or Sonnet 5.5 can use. Sharing happens within a pair: Claude Opus 5.5 shares its set with Claude Opus 5.6, and Claude Sonnet 5.5 shares with Claude Sonnet 5.6. Claude Haiku 5.5 has its set to itself.